**Q: I've got a `.env` file sitting in my project folder. Am I right that the Commit Commands Plugin's `/commit` is meant to leave files like that out?**

You are right. The README for Anthropic's Commit Commands Plugin for Claude Code lists, among the features of `/commit`, that it avoids committing files with secrets, and it gives `.env` and `credentials.json` as its examples. The same README names two further traits of the commits it makes. The command follows conventional commit practices, and it includes Claude Code attribution in the commit message, so the message credits Claude Code. The README's best practices also advise reviewing the staged changes before committing, which is a chance to confirm that `.env` is not among them.